**Q: Atlar connector for Claude: any tools for analysis or forecasting?**

There are five. The Atlar connector, which lets Claude query live data in the Atlar treasury platform, has three analytics tools that share the `analytics_` prefix:

- `analytics_describe_dataset`
- `analytics_raw_data`
- `analytics_statistics`

It also has two forecasting tools:

- `cashflow_forecast`
- `forecast`

These appear in the tool list on Atlar's listing in the Claude marketplace. That listing names forecasting as one of the areas Atlar unifies for finance teams, and it includes cash flows and forecasts among the live data that Claude can query through the connector.